Under HIPAA, the Files API carries the data handling status "Not eligible". The Files API is the part of Claude Platform that accepts uploads, returns a `file_id` for each, and serves downloads of files created by skills or the code execution tool. Being available on all models and on four platforms does not change this: availability and HIPAA eligibility are stated separately, and the Files API is not eligible for HIPAA.